**Who added this connector, and what does it restrict?**

An administrator reviewing a Claude Enterprise organization can learn who added each connector, whether it's on and which tools it restricts, even for connectors that came from Anthropic. The answers come from `GET /v1/organizations/connectors`, or from `GET /v1/organizations/connectors/{connector_id}` for one connector. Appending `/rbac_roles` to the second path shows what every custom role allows on it. These are beta Connectors API (Admin API) calls, not offered where HIPAA readiness is enabled.

```bash
curl --fail-with-body -sS \
  "https://api.anthropic.com/v1/organizations/connectors/$CONNECTOR_ID/rbac_roles" \
  -H "x-api-key: $ANTHROPIC_COMPLIANCE_ACCESS_KEY" \
  -H "anthropic-version: 2026-10-21" \
  -H "anthropic-beta: ce-connectors-2026-09-16"
```